**Q: Is batching on the Claude API just a flag on my usual message call, with the answers coming back in the response?**

It isn't a flag. Batch processing on the Claude API has endpoints of its own and its own request format, so you build the submission in that format and send it to the batch endpoints. Getting the output is a separate step: your client polls for the results, which means it checks back repeatedly until they are available. Plan for two pieces of code, one that submits the batch and one that polls. The endpoints, request format and polling procedure are described at `https://platform.claude.com/docs/en/build-with-claude/batch-processing.md`.